An entry with `"type": "fallback_message"` in `usage.iterations` signals that a fallback model ran. It belongs to server-side fallback, the Claude API beta (header `server-side-fallback-2026-07-01`) that hands a refused request to another model. The entry is absent when the requested model answered. It also appears on turns served by sticky routing, where later requests in a conversation go straight to the fallback model. Those turns have no `fallback` content block and no entry for the requested model, so this entry is the check that covers them.

```json
{ "type": "fallback_message", "model": "claude-opus-4-8", "input_tokens": 412, "output_tokens": 264, "cache_read_input_tokens": 0, "cache_creation_input_tokens": 0 }
```